**Q: Claude Code printed "Plugins changed. Run /reload-plugins to activate." shortly after launch. I didn't install anything. What happened?**

That message comes from the claude.ai plugin sync. Each time you start Claude Code in a terminal (v2.1.273 or later, signed in with your claude.ai account), it syncs the plugins enabled for your account. The sync runs in the background, so it can finish after your session is already under way. If it adds or removes a synced plugin during an interactive session, this notice can appear.

You have two choices. Load the change now by running this in that session:

```
/reload-plugins
```

Or do nothing, and the change takes effect the next time you start Claude Code.